**Checklist lines in the PDF form filling workflow**

Each checklist line in Anthropic's PDF form filling workflow, an example for Agent Skills that include code, ends with the script or file involved in parentheses:

```
Task Progress:
- [ ] Step 1: Analyze the form (run analyze_form.py)
- [ ] Step 2: Create field mapping (edit fields.json)
- [ ] Step 3: Validate mapping (run validate_fields.py)
- [ ] Step 4: Fill the form (run fill_form.py)
- [ ] Step 5: Verify output (run verify_output.py)
```

Arguments are not shown there. The detailed step sections that follow the checklist supply full commands, for instance `python scripts/fill_form.py input.pdf fields.json output.pdf` for Step 4.